**I've been poking around the Claude marketplace and found Brave (AppleScript). I'm curious how it actually drives the browser. What's the mechanism behind it?**

The extension goes through Brave's AppleScript API, which is where the "AppleScript" in its name comes from. Its listing on claude.com says it "uses Brave's AppleScript API to control the browser programmatically." An API is an interface that software calls directly, so the Brave (AppleScript) extension operates Brave Browser by issuing commands through that interface. This programmatic control is what lets Claude manage tabs, navigate, read page content and automate the browser when the extension is added.